`anthropic.BadRequestError` is the Python exception (TypeScript: `Anthropic.BadRequestError`) that a Claude Managed Agents (beta) client catches around sending a `user.custom_tool_result`. The server can refuse that answer with a 400 when it comes after the call's thread was archived. A loop following dynamic workflow runs logs `error.message` and goes on. The TypeScript form rethrows any other error.

```python
try:
    client.beta.sessions.events.send(
        session.id,
        events=[{
            "type": "user.custom_tool_result",
            "custom_tool_use_id": event.id,
            "content": [{"type": "text", "text": result}],
        }],
    )
except anthropic.BadRequestError as error:
    print(f"Answer to {event.name} refused: {error.message}")
```